A background, overlay or border in a Zoom immersive layout has to be supplied as a JavaScript `ImageData` object, and the Zoom plugin's guide warns explicitly that it is not base64. The app paints onto a canvas, reads the pixels back with `ctx.getImageData()`, and passes the result along. It should keep the `imageId` from the response so that `clearImage()` can remove the picture afterwards. The Zoom Apps SDK method involved is `drawImage`:

```javascript
const imageData = ctx.getImageData(0, 0, 1280, 720);
const { imageId } = await zoomSdk.drawImage({ imageData, x: 0, y: 0, zIndex: 0 });
```